**What might conflict when I add async tools to an existing agent?**

*Experienced with the Messages API, about to retrofit async tools (running results plus the `wait_20261101` tool). Which features should I review first?*

Five have limits when used together with async tools: the `thread` field, server tools, the MCP connector, programmatic tool calling and server-side fallback. Review each one that your agent uses. For three of them, one restriction concerns the calls themselves: a call to a server tool, a call to an MCP connector tool, and a call that Claude's code made through programmatic tool calling can't be answered with `status: "running"`. Batch processing and compaction on demand are in a stricter category, since async tools aren't available with them at all.